Read first, run second: every action and condition in each role's policy is written out in a file you can inspect before anything is created in your AWS account. This applies to Amazon S3 buckets used as customer-owned storage for Enterprise Frontier Safeguards, which is in beta. Whether the file is Terraform or a CloudFormation template, the step that supplies it is **Create in AWS**.